**Q: We generate a daily sales briefing that's only useful for 24 hours. Can the copy we upload to Claude time out without a cleanup job?**

It can expire. In the Claude Files API, add `expires_in_seconds` beside `file` when you upload (TypeScript SDK 0.119.0 or later):

```typescript
const temporary = await client.files.upload({
  file: await toFile(fs.createReadStream("report.pdf"), undefined, {
    type: "application/pdf",
  }),
  expires_in_seconds: 86400,
});
```

Here 86400 seconds is one day from the upload. Two cautions apply. A message that references the file after it expires fails, so stop using yesterday's ID in time. Expiry also isn't a guaranteed-deletion control; read the File expiration part of the Files API documentation before relying on it for data handling.